Leila builds the operations dashboard for a university research computing group. After a script switches off a workload identity federation rule for a workspace, she wants the dashboard to show a line confirming which rule and which workspace were involved.

The reply from the Claude API's beta Remove Federation Rule Workspace endpoint (`DELETE /v1/organizations/federation_rules/{federation_rule_id}/workspaces/{workspace_id}`, called with an `org:admin` OAuth access token, not an Admin API key) supplies those values. A 200 response looks like this:

```json
{
  "federation_rule_id": "federation_rule_id",
  "type": "federation_rule_workspace_deleted",
  "workspace_id": "workspace_id"
}
```

Here `type` is `"federation_rule_workspace_deleted"`, `federation_rule_id` is the tagged ID of the rule, and `workspace_id` is the tagged ID of the workspace named in the delete request. Leila should word her line carefully: removal is idempotent, so the request also succeeds when the enablement had already been removed.